**Sample design-doc prompt for Claude Cowork**

This sample prompt asks Claude Cowork for a design doc in the team's RFC (design proposal) template. Its example topic is an event pipeline migration, and it is run with Claude pointed at a working folder such as `RFCs / 0087-streaming-events`. It works with or without the Engineering plugin.

```
Write a design doc for moving our event pipeline from batch to streaming. Look up prior art and architecture constraints, then draft the proposal in our RFC template: problem, goals and non-goals, two or three approaches with trade-offs, the recommendation, and open questions. I'll fill in the parts only I know.
```